**I assumed web search would just work for my Managed Agents agent on Amazon Bedrock, so I added a config for it. Why am I getting a 400?**

Amazon Bedrock does not support the `web_search` tool for Claude Managed Agents, and it does not support `web_fetch` either. In a Create Agent request (`POST /anthropic/v1/agents`, a beta endpoint), any `configs` entry inside the `tools` array that names one of these two tools makes the request fail with a 400 error. The entry is rejected, not ignored. To get the agent created, look through the `configs` entries in your `tools` array, remove every one that names `web_search` or `web_fetch`, and send the request again.